An engineering director at a logistics firm keeps hearing colleagues talk about AI that does more than generate code, and she wants a working definition before a planning meeting. What exactly is this category of tool?

Anthropic's guide on scaling agentic coding across an organization supplies one. It defines agentic coding tools as AI systems that act as autonomous coding agents. Three abilities make up the definition: the tools can understand context, plan approaches, and execute entire coding tasks, and they do this with minimal human oversight. The guide describes them as "a leap beyond traditional AI code generation."

For her meeting, the director can test any tool against those three abilities. She can ask whether it understands the surrounding context, whether it plans an approach, and whether it carries a whole task through. She should also note that the guide says minimal oversight, which still leaves a role for people.